**Q: The murder mystery business talk at Code with Claude London used Claude Code for tax work, right?**

That matches the session description. For the Code with Claude London talk "From idea to income: how I built an AI-powered murder mystery game business with Claude," the listing on claude.com includes the line "Cross-border VAT compliance automated with Claude Code agent." VAT stands for value-added tax, and the compliance work named is the cross-border kind. It is the last of three topics in the description, following the work of getting Claude to write coherent multi-character narratives with interlocking clues and a generation pipeline for print-ready PDF kits. Of the three, the VAT topic is the one where Claude Code is named.